**How a pull request can influence its own evaluation**

What an author writes in a GitHub pull request can affect how it's evaluated, even though the rules come from elsewhere. Claude Approvals, the check that reports who has to approve the change, takes both policy files and classifier definitions from the default branch. The author's text remains a way in, because it can steer the answer of a classifier, the component whose result `if` and `reuse` conditions in the policy can read.